Amara copied a prompt snippet from a colleague that tells the model to open skill files from disk. Her hosted assistant has no file-reading tool, so the snippet describes an action the model can't take. It does have a tool she registered for fetching instructions by name.

Her setup is dedicated tool activation in Agent Skills, and the instruction block beside the skill catalog (the list of skill names and descriptions) should be worded for it:

```
The following skills provide specialized instructions for specific tasks.
When a task matches a skill's description, call the activate_skill tool
with the skill's name to load its full instructions.
```

Here `activate_skill` is an example name for the tool. The block tells the model the trigger, a task that matches a skill's description, and the action, a tool call with the skill's name. Amara keeps it this short.